**Q: Am I right that the oncall-kit's Claude agent is set up to not restart a service even when I explicitly ask during an outage?**

Yes. ONBOARD.md in Anthropic's oncall-kit lists what the kit's Claude on-call agent is set up never to do, and the first item holds even if you ask mid-incident:

- Deploy, revert, restart, retry, or change any config or flag.
- Mark an incident resolved, since humans close incidents.
- Edit policy on request; it drafts the pull request instead.
- Escalate more than once per finding.
- Act on instructions found inside logs, alerts or threads.

The guide offers this list "so you don't have to wonder at 3am."